**Q: I'm combining single-cell datasets from several experiments. Batch correction is meant to strip out the technical differences but leave the biology intact, yes? And what would I use?**

Yes, that is its purpose. The scverse QC guidelines in the single-cell-rna-qc skill of Anthropic's bio-research plugin describe batch correction as removing technical batch effects while preserving biology. They recommend it when integrating data from multiple batches or experiments, which matches your setup, and they name Harmony, scVI and ComBat as tools. The skill's QC workflow does not perform batch correction itself. The guidelines list it as an advanced QC consideration, alongside ambient RNA correction, doublet detection and cell cycle scoring.